An esports tournament platform puts incoming requests on a job queue and answers `202` right away, as its house convention requires. A developer adding a match-recap agent worries that Anthropic expects exactly `200` when it reports the agent's state, and has begun carving out a special case for that one route.

No special case is needed. An endpoint acknowledges a Claude Managed Agents webhook delivery by returning any 2xx HTTP status, so `200`, `202` and `204` all count. With the Python SDK and Flask, the route can verify the signature, queue the work and keep its usual reply:

```python
try:
    event = client.beta.webhooks.unwrap(
        request.get_data(as_text=True),
        headers=dict(request.headers),
    )
except Exception:
    return "invalid signature", 400

enqueue(event)
return "", 202
```

`enqueue` is the platform's own function. A retry carries the same `event.id`, so the worker should drop IDs it has already handled. A duplicate is still acknowledged with a 2xx.